**Filtering models by lifecycle stage with the Python SDK**

Reading a model's lifecycle stage and filtering on it at `/v1/models` became available in the Anthropic Python SDK on 2026-10-07. From that release, model capabilities also covered web search support, code execution support and the thinking type `disabled`, while model objects carried `line`. On the organization side, role-based access control (RBAC) roles received `display_name` as `name` became deprecated, and the call that lists workspaces accepted `include_default`. These changes shipped as version 1.12.0.